**Q: I'm new to this. My MCP server's resource metadata points to an authorization server at the root of its domain, and I figured Claude.ai would look at the OpenID configuration first. Have I got that right?**

A: The order is the reverse. When Protected Resource Metadata (PRM) from a Model Context Protocol (MCP) server returns a root-level authorization server, such as the example `https://auth.example.com/`, Claude.ai uses these discovery URLs:

```
1. https://auth.example.com/.well-known/oauth-authorization-server
2. https://auth.example.com/.well-known/openid-configuration
```

The `oauth-authorization-server` address comes first, and `openid-configuration` is second. This sequence appears in a draft deprecation announcement, effective January 8, 2026, in Anthropic's anthropics/claude-ai-mcp repository. The same draft gives a separate list of three URLs for an authorization server that has a path.